`cma-server` is the Docker Compose service that runs the server in self-hosted Claude Managed Agents. During a database restore, naming it in the `up` command starts the old release's server and leaves the sandboxes for later, so that you can correct the restored records first:

```bash
docker compose up --build -d cma-server
```

A stack that uses `docker-compose.scale.yml` also has a load balancer to start. Add `lb` at the end of the command for that. Old releases earlier than 0.16.0 use earlier service and command names.